**Q: I'm tracing how Claude for Manufacturing skills read a confirmed rate. Where do they find it, and how is it cited?**

A skill turns to a confirmed rate when the matching `MFG_*` environment variable isn't set. It reads the plant's rates file, which is the `## Plant rates` block at the `rates_path` returned by `plant_setup.py find`. That block is brought in from the private `Plant rates: <company>` page in the user's Claude account. For an older profile, the skill reads the profile's own `### Commercial rates` section instead.

The skill prices on a confirmed rate with no label, unlike a placeholder, and cites it as "plant profile, confirmed by <name> on <date>".